**`--tool-arg` and declared property types (MCP Inspector CLI)**

`--tool-arg`, the MCP Inspector CLI flag that passes `key=value` arguments to `tools/call`, treats declared properties according to the tool's input schema. A property declared `"type": "string"` receives the text exactly as typed, so `zip=10001` sends `"10001"` and `version=1.10` sends `"1.10"`. A property declared `number`, `integer`, `boolean`, `object` or `array` is JSON-parsed, so `count=1` sends `1`. When the value doesn't parse to the declared type, the run ends with a usage error, exit code `1`, that names the offending key.

```bash
--tool-arg zip=10001   # string property: "10001"
--tool-arg count=1     # number property: 1
```